Writing a Zoom status message into a label from C# has to happen on the UI thread, the partner-built Zoom plugin's SDK wrappers guide warns. A WinForms form wraps the update like this:

```csharp
this.Invoke((MethodInvoker)delegate {
    statusLabel.Text = $"{status}: {message}";
});
```

A WPF window uses its dispatcher instead:

```csharp
Dispatcher.Invoke(() => {
    StatusLabel.Content = $"{status}: {message}";
});
```

Both snippets are the body of `OnSessionStatusChanged(string status, string message)`, the handler for the Zoom wrapper's `SessionStatusChanged` event.